Anthropic's guide "Zero Trust for AI agents" holds that the organizations best positioned for the shift to AI-accelerated threats will not necessarily be the ones with the most advanced AI. It names two traits that will mark them. Their fundamentals are strong enough that AI-assisted scanning finds fewer bugs in the first place, and their agent deployments were architected for breach from day one.